**Planning a historical backfill of Claude usage and cost**

Loading past data into a warehouse means working in windows of 31 days or fewer. The earliest window can't begin before January 1, 2026, or more than 456 days ago. With no end given and no time bucket set, a window closes after 31 days or at the current time, whichever comes first. These rules govern `starting_at` and `ending_at` in the beta Usage and Cost Analytics API on Claude Platform. Queries grouped by claude.ai project or project tag follow separate limits for range, time bucket, and `ending_at`.